Eight kinds of object have a creation tool named for them in a test automation plugin on claude.com. Tests, plans and flows correspond to create_mabl_test, create_mabl_plan and create_mabl_flow. Applications, branches and environments correspond to create_mabl_application, create_mabl_branch and create_mabl_environment. Credentials and data tables correspond to create_mabl_credentials and create_mabl_data_table. These tools belong to the mabl MCP server in the Claude marketplace.